# Decision guide: effort, model choice, output length and usage in Claude Code

Several March 2026 releases of Claude Code added controls that are easy to confuse. Start from the need.

**You want to set the model's effort level yourself.** Use the `/effort` slash command, which arrived in 2.1.76 (March 14, 2026). If the level is on auto, 2.1.80 (March 19, 2026) made `/effort` display what auto currently resolves to, matching the status bar indicator.

**One skill or slash command needs its own effort level.** Put `effort` in its frontmatter, the YAML header of its file. Version 2.1.80 added this field for skills and slash commands, and it overrides the model effort level when that skill or command is invoked.

**The `/model` picker lacks an entry you need.** Set the `ANTHROPIC_CUSTOM_MODEL_OPTION` environment variable, added in 2.1.78 (March 17, 2026), to add a custom entry. The optional variables `ANTHROPIC_CUSTOM_MODEL_OPTION_NAME` and `ANTHROPIC_CUSTOM_MODEL_OPTION_DESCRIPTION` control how it is displayed.

**You need to know how long a response may be.** Release 2.1.77 (March 17, 2026) raised the default maximum output for Claude Opus 4.6 to 64k tokens. It also lifted the upper bound to 128k tokens for both Opus 4.6 and Sonnet 4.6. The larger default was announced for Opus 4.6 only.

**You want to watch Claude.ai rate limit usage while working.** Read the `rate_limits` field in a statusline script, the script that produces Claude Code's status line. Added in 2.1.80, the field covers a 5-hour window and a 7-day window and provides `used_percentage` and `resets_at`.